# How to rename a telemetry destination on Claude Platform on AWS

This procedure uses curl to call the Claude API's beta Update a Telemetry Destination operation through Claude Platform on AWS. A telemetry destination is the OTLP/HTTP endpoint to which an organization's OpenTelemetry spans are exported.

1. **Collect the values.** Set `AWS_REGION`, `AWS_ACCESS_KEY_ID`, `AWS_SECRET_ACCESS_KEY`, `AWS_SESSION_TOKEN`, `ANTHROPIC_AWS_WORKSPACE_ID`, and `DESTINATION_ID` (the `tdst_...` ID).
2. **Build the URL.** The region belongs in the hostname, `aws-external-anthropic.$AWS_REGION.api.aws`, and the path is `/v1/organizations/telemetry_destinations/$DESTINATION_ID`.
3. **Sign the request.** Authentication here is AWS SigV4, AWS's request-signing scheme, and no Bearer API key is sent. Give curl `--aws-sigv4 "aws:amz:$AWS_REGION:aws-external-anthropic"`, whose last segment is the service name, and supply the key pair through `--user`.
4. **Add the session token** in an `x-amz-security-token` header.
5. **Name the workspace** in an `anthropic-workspace-id` header.
6. **Fill in the body.** The base pattern for this call ends in `-d '{}'`, which is a placeholder, since an update has to send at least one field. For a rename, send `display_name`, a string of 1 to 255 characters. Sending `null` clears the name.

```bash
curl https://aws-external-anthropic.$AWS_REGION.api.aws/v1/organizations/telemetry_destinations/$DESTINATION_ID \
    -H 'Content-Type: application/json' \
    -H 'anthropic-version: 2026-10-21' \
    --aws-sigv4 "aws:amz:$AWS_REGION:aws-external-anthropic" \
    --user "$AWS_ACCESS_KEY_ID:$AWS_SECRET_ACCESS_KEY" \
    -H "x-amz-security-token: $AWS_SESSION_TOKEN" \
    -H "anthropic-workspace-id: $ANTHROPIC_AWS_WORKSPACE_ID" \
    -d '{"display_name": "Production collector"}'
```

A 200 response returns the destination object. If another request changes the same destination while this update runs, the API answers with a 409 `conflict_error`; read the destination again and then retry.